**A ski resort worries about losing the steering wheel**

The developer of a ski resort's guest assistant likes the idea of hosted infrastructure but fears the result will be a black box with no say over tone, data or sources. The assistant currently runs as a Messages API loop.

Claude Managed Agents (beta) takes over the loop and leaves four areas in the developer's hands:

- **System prompt and model:** the same fields as before, now set on the agent definition.
- **Custom tools:** a lift-status lookup is declared with JSON Schema, and the resort's client runs it when an `agent.custom_tool_use` event arrives.
- **Web search and web fetch settings:** `allowed_domains`, `blocked_domains`, `max_content_tokens` and `user_location` remain, set once in the agent toolset's `configs` array; `max_uses`, `citations` and `cache_control` are not available.
- **Context:** trail maps and resort policies can be injected through the system prompt, file resources or skills.